# The Compliance-Certification Gate in the Gap-Surfacer Skill

Anthropic's claude-for-legal GitHub repository contains a plugin called regulatory-legal, which compares new regulations with a company's policy library and records the mismatches as gaps. Its gap-surfacer skill tracks those gaps until they are closed. The skill treats two actions as consequential and places a gate in front of them.

The first action is closing a gap as resolved. The second is producing any output that certifies compliance with a regulatory requirement, which covers an internal attestation, a board report, an audit response or a regulator response. Before either action, the skill instructs Claude to read the `## Who's using this` heading in `~/.claude/plugins/config/claude-for-legal/regulatory-legal/CLAUDE.md` and look at the Role recorded there.

A Role of Non-lawyer triggers a question: has the user reviewed this with an attorney? Claude is told not to mark the gap closed, and not to produce the certification, without an explicit yes. Status reports and tracking views fall outside the gate, so a non-lawyer can see what is open or overdue without answering the question.

The skill gives its reasoning in the message shown to the user. Certifying compliance or closing a gap as resolved has legal consequences, and it names two of them. A certification that is later shown to be wrong can be used against the company. A gap that is closed too early leaves the exposure unaddressed.

A separate limit applies alongside the gate: the skill does not close gaps on its own. Closure needs a resolution note, and it needs a person to have carried out the action that the note describes.